**Comparing Four Groups of Tools in the Leadfeeder Connector for Claude**

The tools listed for the Leadfeeder connector for Claude can be sorted into four groups by their names, and each group has its own naming pattern.

| Group | Tools |
|---|---|
| Lists and tags | `create_list`, `delete_list`, `add_company_to_lists`, `add_contact_to_lists`, `create_tag`, `delete_tag`, `assign_tags_to_company` |
| Enrichment | `create_company_enrichment_job`, `estimate_company_enrichment_job`, `create_find_contact_data_job`, `estimate_find_contact_data_job`, `enrich_ip` |
| Custom fields and web visit feeds | `create_custom_field`, `delete_custom_field`, `create_web_visits_custom_feed`, `delete_web_visits_custom_feed` |
| Retrieval | `get_account_info`, `get_buyer_persona`, `get_buyer_personas`, `get_campaign`, `get_campaign_stats`, `get_campaigns`, `get_companies_by_ids`, `get_company` |

Two of the groups pair creation with deletion. Lists, tags, custom fields and web visits custom feeds each have a `create_` tool and a matching `delete_` tool. The list and tag group goes further with three tools named for adding or assigning: one adds a company to lists, one adds a contact to lists, and one assigns tags to a company.

Enrichment pairs its tools differently. Each of its two job types, company enrichment and finding contact data, has an `estimate_` tool alongside its `create_` tool. The name `enrich_ip` stands apart, with neither prefix.

All eight retrieval tools begin with `get_`. Several come in singular and plural forms, such as `get_buyer_persona` and `get_buyer_personas`, or `get_campaign` and `get_campaigns`. Campaigns have a third tool, `get_campaign_stats`. Companies are covered by `get_company` and `get_companies_by_ids`, and the account by `get_account_info`.